**Q: My understanding is that the Type plugin only hooks Claude up to our team's chat history. Is that right?**

No, its scope is wider than chat. Type's listing in the Claude marketplace names four things that the plugin connects Claude to: a team's conversations, its documents, its skills, and its business tools. Conversations are only one of them. The purpose, in the listing's words, is to let you "move from understanding the work to getting it done." Type, for context, is described there as a shared workspace where teams build on one another's AI work.